**What can the BioRender connector for Claude actually do?**

*I saw BioRender listed among Claude's connectors. Is it just a search box for clip art, or does it do more than that?*

It does more. The BioRender connector, also called the BioRender integration, links Claude to your BioRender account and handles three jobs. First, it searches BioRender's library of scientific templates, which helps when you need content for a presentation, poster, grant proposal figure or journal graphical abstract. Second, it finds your own BioRender files and files shared with you. Third, it drafts new figures, starting from a written description, a sketch or a template. You need an active BioRender account to use it. Searching is free on all BioRender plans, while drafting a figure counts toward your BioRender AI usage.